`design-mcp-workflow` is a skill in the partner-built Zoom plugin for Claude, kept in the anthropics/knowledge-work-plugins GitHub repository at `partner-built/zoom-plugin/skills/design-mcp-workflow/SKILL.md`. Its job is to design a Zoom MCP workflow for Claude, meaning a setup in which Claude works with Zoom through tool calls. The skill's description names three occasions for it: deciding whether Zoom MCP fits a task, planning tool-based AI workflows, and separating MCP responsibilities from REST API responsibilities.